**The Claude Code Prettier hook is silent on success**

The `PostToolUse` formatting hook in Claude Code, which runs the command below after `Edit` or `Write`, prints nothing in the conversation when it succeeds. Confirm it ran by looking at the edited file. One test: ask Claude to add a line with single-quoted strings to a JavaScript file, then open it. Under Prettier's default settings, the strings come out double-quoted.

```bash
f=$(jq -r '.tool_input.file_path') && npx prettier --write --ignore-unknown "$f"
```